An incident-triage agent streams its responses, and the diagnostic header its developer relied on is sometimes missing. She still needs to find the request where history changed. The agent uses Claude Fable 5.2, whose preserved thinking binds each `thinking` block to three parts of the request: the system prompt, the tools and the earlier messages. The `anthropic-thinking-prefix-mismatch` header is unpublished and can be missed on streamed responses, so its absence means only that no diagnosis arrived.

A client-side digest removes the dependency. For every Claude API request, the app logs a hash of the canonical `system`, a hash of the name-keyed `tools`, and a hash of `messages` up to each replayed thinking block. Comparing these across one conversation's turns reveals where a value changed. The request where the digest changed is the request after the edit, and the differing hash points to the bound part involved.